The morning after a status conference, a supervising partner checks the automated report and reads that nothing new has been filed. She considers telling the client that the case is unchanged. The README for the `docket-watcher` managed-agent template, in Anthropic's anthropics/claude-for-legal repository, cautions against that inference: "A quiet docket is not a clean docket." Clerks docket late, and minute entries sometimes arrive days after the event they record. The agent pulls new filings since its last check, so it can report only what has reached the feed. "No new filings" is therefore a statement about the feed and not a statement about the case. Something decided at the conference may not have been entered yet, so the partner should not take the empty report as evidence that nothing happened.